Going idle, hitting a budget, and terminating are three session changes that a monitoring service should hear about. Claude Managed Agents (beta) has a webhook for each, and your handler should check the signature of every delivery. Termination arrives as `session.status_terminated`, and a reached budget arrives as `session.budget_reached`. Idling arrives as `session.status_idled`, which is sent whatever the cause, so a pending approval is only one possible explanation.